From an old slide deck, the developer of a used-book pricing assistant copies a per-model savings figure into her Claude API cost spreadsheet. The figure may be stale, since per-model numbers change with each model release.

Per-model figures for sizing a cost lever come from a freshly fetched copy of Anthropic's Cost Optimization page. She applies them to her workload's own spend components, measured or estimated, to get each lever's ceiling, the most it could save. For example, the page's published tradeoff curves are applied to her biggest spend concentrations to size an effort or model change, carried as a range.

If the fetch fails, the slide deck and her memory are no substitute. She carries that ceiling as a relative bucket, "largest / medium / small", with no specific figure attached.